**Finding how much of a call's output was thinking in the Claude Cookbooks latency data**

The share of a model call's output tokens that went to thinking is recorded for every call in the Claude Cookbooks latency optimization results, under the name `call_thinking_tokens`. It sits beside three other fields with one entry per model call: `call_secs`, `call_first_token_secs` and `call_output_tokens`. The same line also holds `correct`, `secs` and the four token counts priced in `PRICE`, namely `input_tokens`, `cache_write`, `cache_read` and `output_tokens`. Both `sweep.jsonl` and `baseline.jsonl` carry this set.